Suppose a developer has created an agent in Claude Managed Agents, now needs to modify it, wants to look at its versions afterwards, and will eventually retire it to the archive. Each need maps to one lifecycle operation: update for the modification, list-versions for the versions, and archive for the last step. Together with create, these make up the four operations of agent setup.